**Q: My Claude API response stopped partway through a tool call, and it looks like it ran into the output length limit. Should I try to patch up the half-finished call myself?**

Retry the request with a higher `max_tokens` value. That is the fix given in the evaluation of the Claude Cookbook's Retrieval Augmented Generation (RAG) guide, published July 2, 2024 and based on the Claude documentation of that time.

The situation it covers is specific: Claude's response contains an incomplete tool use block, meaning the part of the response where Claude calls a tool, and the cause is that the response hit the `max_tokens` limit. When both conditions hold, send the request again with `max_tokens` raised so that the tool use block can be completed.